Step 5 of `reg-gap-analysis`, a skill in the AI Governance plugin of Anthropic's claude-for-legal repository, produces a remediation plan. It opens with a work-product header that differs by the user's role, followed by these lines:

```markdown
**Effective date:** [date]
**Enforcement begins:** [date if different]
**Applies to us as:** [Builder / Deployer / Both]
```

A builder develops or provides an AI system, and a deployer uses it. Four parts follow: Must-do before enforcement, Should-do, Already compliant, and Accepted gaps. The first two are tables listing gap, fix, owner, due date and status.